High churn and low repeat engagement indicate a problem at the Retention stage of the marketing funnel. The places to intervene are onboarding, email nurture, product experience and support. That diagnosis and those four levers make up the Retention row of a table matching funnel stages to fixes, in the performance-report skill that Anthropic includes in its Marketing plugin.